**`null` in Claude Tag channel settings**

`null` clears a Slack channel's own value for a setting in the Claude Tag API, which is in beta for Claude Enterprise organizations. The channel then goes back to the value from its workspace or from the **Slack** page in Claude Tag settings. `reply_mode`, the setting for when Claude replies, is the exception: it can't be cleared, so send `{"type": "automatic"}` for it. This body clears the channel's model choice:

```json
{"settings": {"model": null}}
```